`client.beta.messages.batches.results` fetches the results of a message batch in the beta namespace of the Anthropic Python SDK. It takes a single argument, `message_batch_id`, and sends GET /v1/messages/batches/{message_batch_id}/results. The value it returns is a `JSONLDecoder[BetaMessageBatchIndividualResponse]`, a decoder whose item type is `BetaMessageBatchIndividualResponse`. In the snippet, `client` is the SDK client.

```python
results = client.beta.messages.batches.results(message_batch_id)
# returns JSONLDecoder[BetaMessageBatchIndividualResponse]
```